**`ant` CLI pointed at our own Managed Agents server. What credential does it authenticate with?**

The server API key. In self-hosted Claude Managed Agents, where you run the service on your own infrastructure, that key authenticates requests to your server. Three kinds of clients hold it: your applications (code and scripts that reach the server through the SDK or the `ant` CLI), the `ant` CLI itself, and `cma-server-admin`, the admin CLI that creates environments and their environment keys. Don't confuse it with the deployment's two other credentials. The inference credential is held by the server for its model calls, and the environment key is held by the workers that poll the server for work.